Priya maintains a logistics dashboard in Kotlin and wants her chatbot to offer Claude whatever tools a warehouse MCP server exposes, including one tool that takes no arguments at all. MCP (Model Context Protocol) describes tools in its own format, so each entry from `mcp.listTools()` has to become an Anthropic SDK `ToolUnion`. The Kotlin MCP client tutorial does this mapping. It uses protocol version 2025-11-25, as supported by the latest stable Kotlin SDK, and cannot connect to servers that accept only 2026-07-28.

```kotlin
tools = mcp.listTools().tools.map { tool ->
    ToolUnion.ofTool(
        Tool.builder()
            .name(tool.name)
            .description(tool.description ?: "")
            .inputSchema(
                Tool.InputSchema.builder()
                    .type(JsonValue.from(tool.inputSchema.type))
                    .properties(tool.inputSchema.properties?.toJsonValue() ?: EmptyJsonObject.toJsonValue())
                    .putAdditionalProperty("required", JsonValue.from(tool.inputSchema.required))
                    .build(),
            )
            .build(),
    )
}

private fun JsonObject.toJsonValue(): JsonValue =
    JsonValue.fromJsonNode(ObjectMapper().readTree(this.toString()))
```

Her argument-free tool falls back to `EmptyJsonObject`, so it is sent with an empty JSON object as its properties.